During a code review, Tomasz sees a colleague's Terraform block that lists memory stores and wonders which settings it accepts. The block uses `anthropic_beta_bedrock_memory_stores`, a data source in the Anthropic Terraform provider, which is in public beta. It has six arguments, all optional:

- `betas` adds values to the `anthropic-beta` header.
- `created_at_gte` keeps stores created at or after a time.
- `created_at_lte` keeps stores created at or before a time.
- `created_by_me` keeps only stores that the caller created when it is true.
- `include_archived` brings archived stores into the results.
- `max_items` caps how many items are fetched.

Tomasz can check the block against this list. The `items` attribute, which holds the results, is read-only and is not one of the arguments. Since none of the six is required, his colleague may set any of them or leave them all out.